**Does `/code-review` in Claude Code still fan out to a bunch of subagents? I heard it got slimmed down for some models.**

You heard correctly. Claude Code 2.1.274 changed `/code-review` so that it uses leaner inline review prompts where it used to spawn many review subagents. The change has a condition: it applies to every model that has no tuned settings of its own. For such a model, the review runs from inline prompts and the many review subagents are not started. A model that does have its own tuned settings falls outside this change, so what you see depends on the model in your session.